Asking the user to type in client information is the last resort for an MCP client that supports every registration option. Just ahead of it comes the deprecated Dynamic Client Registration, usable when the authorization server supports it. Client ID Metadata Documents rank higher, again subject to authorization server support, and pre-registered client information for that server outranks everything when the client holds it. This ranking is the priority order that the Model Context Protocol (MCP) authorization specification, version 2026-07-28, sets at the SHOULD level.